**Q: I've always deduplicated entity names with edit distance and some blocking rules. Isn't that good enough for a knowledge graph?**

It handles typos, but it fails on real aliases. String similarity measures such as edit distance or Jaccard on tokens, combined with blocking rules, compare how names are spelled. That breaks down on a pair like "Edwin Aldrin" and "Buzz Aldrin", which are two names for the same person.

The Claude Cookbook knowledge graph guide replaces those heuristics by asking Claude to cluster the entities, one entity type at a time (PERSON, ORGANIZATION, LOCATION, EVENT, ARTIFACT). In the guide's Apollo example, written in Python and using `claude-sonnet-5-5` for resolution, "Edwin Aldrin" was grouped as an alias under the canonical name "Buzz Aldrin", and 23 unique names became 21 canonical entities.